Tomás runs identity systems for a freight company. His team's shipment-tracking MCP server publishes metadata that loads fine, but connecting it in claude.ai still fails. His login system offers no way for a new application to identify itself, and nobody has set one up for Claude by hand.

A Claude connector that uses OAuth needs a client identity, and Claude can obtain one in three ways:

- **Dynamic client registration (DCR, RFC 7591):** the authorization server metadata includes a `registration_endpoint`.
- **Client ID Metadata Documents (CIMD):** the metadata advertises `"client_id_metadata_document_supported": true`.
- **A pre-registered client:** the connector uses pre-registered credentials.

With none of these, Claude can't obtain a client identity and OAuth discovery fails, which can appear as "Couldn't reach the MCP server." Tomás should open whichever authorization server metadata document resolves, look for either field, and add one of them or use a pre-registered client.